# Allow and block entries side by side in Claude Tag

Both kinds of domain entry live in a Claude Tag Bundle, name hosts, and govern Claude's network requests to them, which is how a Bundle controls the services that Claude can reach. Their defaults and risks differ. The Claude Tag API is in beta and available only to Claude Enterprise organizations.

| | Allow entry | Block entry |
|---|---|---|
| Typical purpose | Let Claude call a service that needs no credential, such as a status API | Refuse requests to a host that Claude could otherwise reach |
| Default methods | `GET`, `HEAD`, `OPTIONS` | Every method |
| Default ports | 443 | Every port |
| Main risk | Can take away access that the environment already gave | Doesn't stop every way of reaching the host |

## The risk in allowing

The environment is the sandbox that Claude works in. If it already allows a host, adding an allow entry can leave Claude with less access than before: `POST` requests can be refused, and client certificates can break. A method or port keeps working when it is listed in the entry's match fields.

## The risk in blocking

A block entry is broad by default, covering every path as well as every port and method. Some access still falls outside it, such as a page opened with Claude's fetch tool.

## Adjusting the scope

Two match options change what an entry covers. A wildcard host extends it to subdomains, and path patterns confine it to some paths. Narrowing deserves more caution on the block side, since blocking only part of a host is less dependable and can break some tools.

## A shared use

Entries of both kinds also serve audits of which hosts a Bundle allows or blocks.